# First-day checklist: preparing a laptop for Claude API work in Ruby

New members of a team that calls the Claude API through the Anthropic Ruby SDK can work through these steps in order.

1. **Check the interpreter.** The SDK needs Ruby 3.2.0 or a later release.
2. **Install the library.** Its gem name is `anthropic`. From the application directory, let Bundler record it in the `Gemfile`:

   ```bash
   bundle add anthropic
   ```

   Types and docstrings arrive with the gem in YARD, RBS and RBI form, Sorbet types among them.
3. **Provide a key.** Put it in the `ANTHROPIC_API_KEY` environment variable. A bare `Anthropic::Client.new` picks it up from `ENV["ANTHROPIC_API_KEY"]`, so the `api_key:` argument can be left out.
4. **Find out how the key is scoped.** A personal or service account key that is scoped to the organization needs one more thing on requests: the workspace ID, carried in the `anthropic-workspace-id` header.
5. **If you sign in with `ant auth login`, learn the renewal command.** The sign-in stores an access token, and the Ruby SDK never renews it. Once it lapses, calls fail with an authentication error. This command fixes that:

   ```bash
   ant auth print-credentials --access-token > /dev/null
   ```

   It renews and saves the token when the token has already expired or has 2 minutes or less remaining. Keep the redirect, which stops the token from landing in your terminal or in logs.
6. **Leave the app running.** The SDK reads the fresh token on its next request, so a restart is unnecessary. A warning that the token couldn't be renewed means you should run `ant auth login` again.